To fill a training range with realistic traffic, a developer generates huge synthetic log files. Each file needs about 250,000 tokens, so he stitches together several replies from Claude Mythos 5.2 and repairs the seams by hand.

A single longer response is possible, but on other models. The Message Batches API supports up to 300k output tokens when the request carries this beta header:

```
output-300k-2026-03-24
```

The supported models are Claude Opus 5.5, Claude Opus 5, Claude Sonnet 5.5, Claude Sonnet 5, Claude Haiku 5.5, Claude Opus 4.8, Claude Opus 4.7, Claude Opus 4.6 and Claude Sonnet 4.6. Claude Mythos 5.2 does not appear in that list, and its maximum output on the synchronous Messages API is 128K tokens. To drop the stitching, he would move this job to a listed model, submit it through the Message Batches API and include the beta header.